**Annotated script: two workspaces, one C# program**

A nightly job sends one Claude API request for its main workspace, logs a rate limit header, and then sends another request for a second workspace. The Anthropic C# SDK covers this with one constructed client and one copy.

```csharp
using System;
using System.Collections.Generic;
using Anthropic;
using Anthropic.Core;
using Anthropic.Models.Messages;

AnthropicClient client = new(new ClientOptions   // (A)
{
    ExtraHeaders = new Dictionary<string, string> { ["anthropic-workspace-id"] = "wrkspc_..." },
});

var otherWorkspace = client.WithOptions(options => options with   // (B)
{
    ExtraHeaders = new Dictionary<string, string> { ["anthropic-workspace-id"] = "wrkspc_other" },
});

using var response = await client.WithRawResponse.Messages.Create(new MessageCreateParams   // (C)
{
    Model = "claude-opus-5-6",
    MaxTokens = 1024,
    Messages = [new UserMessageParam { Content = "Hello" }],
});
if (response.TryGetHeaderValues("anthropic-ratelimit-requests-remaining", out var values))   // (D)
{
    Console.WriteLine(string.Join(", ", values));
}

var message = await otherWorkspace.Messages.Create(new MessageCreateParams   // (E)
{
    Model = "claude-opus-5-6",
    MaxTokens = 1024,
    Messages = [new UserMessageParam { Content = "Hello" }],
});
Console.WriteLine(message.ID);
```

**(A)** The options object is passed to the constructor, with `using Anthropic.Core;` among the imports. All calls made through `client` carry `anthropic-workspace-id` with the value `wrkspc_...`.

**(B)** `WithOptions` receives a lambda that applies a `with` expression to the options. Its return value is a new copy, which the script names `otherWorkspace`.

**(C)** This call happens after the copy was made, yet it still sends `wrkspc_...`, since `WithOptions` never alters the client it starts from. `WithRawResponse` makes the result the HTTP response.

**(D)** `TryGetHeaderValues` takes the header name and works as the `if` test. The values land in the `out` variable and are joined with commas for printing.

**(E)** The copy is used like any client. Its `Messages.Create` request goes out with `wrkspc_other` in the workspace header.